**Exact action list for `AnthropicInferenceAccess` on Claude Platform on AWS, and what's missing from it?**

This AWS managed IAM policy grants `Get*`, `List*`, `CreateInference`, `CountTokens`, `CreateBatchInference`, `CancelBatchInference`, `DeleteBatchInference` and `CallWithBearerToken`. In practice a principal can send messages, count tokens, create, cancel and delete batches, read through the wildcards, and authenticate with an API key.

Left out are:

- creating or deleting files
- managing skills
- managing user profiles
- mutating workspaces
- managing encryption keys
- managing telemetry destinations
- any Claude Managed Agents write action

Reading and writing diverge here. The `Get*` wildcard includes `GetFile`, so the principal can download a file, while uploading one needs `CreateFile`, which the policy does not grant.